**Questions and answers about MCP**

**What does MCP stand for, and is it proprietary?**
The letters stand for Model Context Protocol. It is an open-source standard, and its purpose is to connect AI applications to external systems.

**What does an AI application or agent gain from it?**
It gains access to an ecosystem of data sources, tools and apps. That access enhances the capabilities of the application or agent and improves the experience of the end-user.

**I want an assistant that knows my schedule and my notes. Can MCP help with that?**
Yes. MCP can enable agents to access your Google Calendar and Notion. An agent with that access acts as a more personalized AI assistant.

**I have a Figma design and need a web app. Which combination fits?**
Claude Code with MCP fits this need. MCP can enable Claude Code to generate an entire web app using a Figma design.

**What do the calendar case and the Figma case have in common?**
In each one, an AI application needs something that lives in a system outside it. Google Calendar, Notion and Figma are the external systems, and MCP is the standard that connects the application to them.

**Can something interactive be built with MCP and run inside an AI client?**
Yes, and this kind of project has its own name. MCP Apps are interactive apps, built with the Model Context Protocol, that run inside AI clients.